A passing validation doesn't prove that a customer-managed encryption key (CMEK) works across your Claude API organization. The check exercises no more than one workspace, and a setup such as an AWS key policy that lists workspaces can leave others refused, so test each workspace that uses the key. That caution applies to the `success` status from `POST /v1/organizations/external_keys/{external_key_id}/validate`. The other outcome, `failure`, calls for following the `error` message and revalidating when it says to try again, and for CMEK troubleshooting otherwise.